**Calling a user profile route when you only know the project ID**

A project ID is enough to build the address for a user profile request on Claude Models on Google Cloud (Anthropic managed). Routes under `/v1/user_profiles` leave the workspace out of the URL, as do organization-level routes under `/v1/organizations/` and routes under `/v1/compliance/`. For project `my-project-id`, append the route path to this base:

```text
https://claude.googleapis.com/v1/projects/my-project-id/locations/global/claudeOrganization/invoke
```

The segment that stands in for the workspace is `claudeOrganization`.